A meeting recorded on three calendars and followed by a summary email leaves four documents behind, yet it happened once. A litigation timeline should list it as one event supported by four sources rather than as four separate events. To get that result, duplicate appearances are merged into one entry, and that entry cites all of the documents. This instruction to Claude is Step 4, "De-dupe", in the workflow of the chronology skill (`/chronology`), which belongs to the litigation-legal plugin in Anthropic's claude-for-legal repository on GitHub.